# Ticket to the network team: MCP tunnel client behind our forward proxy

**Background.** We run an MCP tunnel for Claude Enterprise. Its tunnel client opens connections to Anthropic's tunnel endpoints, which its log calls `relay`, and that traffic passes through your forward proxy. This ticket lists the client errors that involve you and those that don't.

**Request 1: inspection.** The running stack logs `certificate signed by unknown authority`. The fix is the forward proxy procedure for MCP tunnels. It starts with choosing what the forward proxy inspects, which we need to decide together. At **Continue the deployment**, we use the case for a running stack.

**Request 2: restrictions.** We also see `HTTP 403 Forbidden`. Issuing a new token doesn't help with this status, so each restriction that our organization uses has to be checked.

- Please allow WebSocket upgrades on the forward proxy.
- Please include the tunnel's organization in any Tenant Restrictions list.
- Please send us the egress addresses. If one is missing from the IP allowlist, an Owner (Owner or Primary Owner) of our claude.ai organization adds it.

**No action needed.** Two kinds of message call for waiting.

`HTTP 503 Service Unavailable` and `authentication service unavailable` leave us waiting for the tunnel client to retry. We don't replace tokens for them.

`relay disconnected, reconnecting` is expected, because Anthropic may close a connection at any time. The client reconnects by itself while new requests use another open connection. We will troubleshoot the connection, and may reopen this ticket, if the `attempt` value keeps rising, if all connections stay down for more than 1 minute, or if a pod stops being Ready.